An app's `sub` values are its own in signing in with Claude (beta). The `sub` is the user identifier, and each OAuth app receives a different one for the same person. If someone signs in through two apps, your product sees two identifiers and may end up with two accounts. Keep sign-in on a single production app for as long as the integration exists.